The default timeouts of the Anthropic Go SDK consist of two limits, and each applies to a single attempt at a request. A non-streaming Messages request times out after 10 minutes per attempt. Separately, for all requests to the Claude API, the default HTTP client waits at most 10 minutes for the response headers. Neither of the two caps the total length of a stream. To limit a whole call, pass a context that has a timeout.